Fitting a Claude Code productivity report to a particular team means changing the prompt that produces it. A team swaps the sample metrics JSON for figures from its real telemetry and writes in context about itself. It can name the time period to cover, add measures such as error rates or deployment frequency, and request a comparison against earlier periods. These five suggestions are the Customization Tips for the ROI report prompt in anthropics/claude-code-monitoring-guide.